**Q: Is the claude-code-playground repository something Claude can treat as an internal scratch space until it's released?**

No. The `CLAUDE.md` file of Anthropic's GitHub repository anthropics/claude-code-playground, a collection of Claude Code setups, skills and demos from the Anthropic DevRel team, opens by saying that the repository is destined to be public. Its instruction to Claude follows directly: "Treat every file as if it were already published." The standard covers every file in the repository, and it applies from the moment a file is written. Claude is told to hold each file to the published standard now, without waiting for the repository's actual release.